**Field Guide: Matching Events to the State of a Claude Managed Agents Session**

What an application should send to a Claude Managed Agents session depends on what the session is doing at that moment.

**The work should be refined against written criteria.** Send `user.define_outcome`. It starts a loop in which the agent iterates and the work is graded against a rubric.

**The agent is running and has to be stopped.** Send `user.interrupt`, the event for interrupting an agent mid-run. Ordinary words from the user travel in `user.message`.

**The session is idle with `stop_reason: requires_action`.** It is blocked until the application answers a tool call. A custom tool call needs its result in a `user.custom_tool_result` event. A call that paused for approval needs an approve-or-deny answer in a `user.tool_confirmation` event; this pause happens under `always_ask`, or under `auto` when the server reached no determination.

**The session is blocked that way, and new system context is ready too.** A `system.message`, the event that appends system-level context on supported primary models, is accepted in this state only if it trails a tool result event inside the same request.

| Contents of the request, in order | Outcome during `requires_action` |
| --- | --- |
| Tool result event, then `system.message` | Accepted |
| `system.message` alone | Rejected until pending tool events are resolved |
| `user.message` with `system.message` | Rejected until pending tool events are resolved |

Async tools relax the last row: with them, a `system.message` may also follow a `user.message` in the same request.